**Q: I assume `${CLAUDE_PLUGIN_ROOT}` works in `@` file references too, not just in shell commands. Is that correct for Claude Code plugin commands?**

That's correct. `${CLAUDE_PLUGIN_ROOT}`, the variable holding the plugin directory's absolute path, expands both in bash execution (the !` syntax) and in file references (the @ syntax). The plugin-dev plugin's command-development reference uses both in one command:

```markdown
---
description: Analyze using plugin script
allowed-tools: Bash(node:*), Read
---

Run analysis: !`node ${CLAUDE_PLUGIN_ROOT}/scripts/analyze.js`

Read template: @${CLAUDE_PLUGIN_ROOT}/templates/report.md
```

After expansion, those two lines become:

```
Run analysis: !`node /path/to/plugins/plugin-name/scripts/analyze.js`

Read template: @/path/to/plugins/plugin-name/templates/report.md
```

In each case the variable is replaced by the plugin's location, shown here as `/path/to/plugins/plugin-name`, and the rest of the path stays as written.